**Q: How does the privacy mod in Claude Code treat MCP tools? I use one that drafts messages, and some of them link to sec.gov.**

For any `mcp__*` tool, the mod tests the whole input, keys included, and refuses the call if it holds the account's email address and a word that declares who is calling. `sec.gov` and `browse-edgar` are normally such words. They don't count when the tool's full name includes `mail`, `message`, `draft` or `event`, because a link in a message isn't a request to the site. A drafting tool with one of those words in its name therefore won't be refused over an sec.gov link, although other words, such as `User-Agent`, still count. Separately, a settings `mcp_tool` hook's own call passes.